**Office hours: two Python services, two ways to join a Claude trace**

*Student:* One of my services calls Claude Managed Agents through the Anthropic SDK, and the other sends plain HTTP. I want the Claude API's OpenTelemetry spans under my own spans in both.

*Instructor:* The method depends on the client. For the first, set up SDK tracing and make the call inside your span, for example `client.beta.sessions.events.send(...)` within `tracer.start_as_current_span("summarize_issues")`. Your span contains the SDK span, and that contains the API span. Send all of them to one observability platform so it can display a single trace.

*Student:* Who builds the W3C `traceparent` header that carries the trace context?

*Instructor:* The SDK does, using your application's propagator. The sampled flag in the header follows your sampler.

*Student:* We propagate with B3.

*Instructor:* Then add the W3C trace context propagator too.

*Student:* And the HTTP service?

*Instructor:* It copies the current span's trace context into its request headers:

```python
import os
from opentelemetry.trace.propagation.tracecontext import TraceContextTextMapPropagator

headers = {
    "x-api-key": os.environ["ANTHROPIC_API_KEY"],
    "anthropic-version": "2026-10-21",
    "anthropic-beta": "managed-agents-2026-04-01",
    "content-type": "application/json",
}
TraceContextTextMapPropagator().inject(headers)
```

To send a user message, POST with those headers to `https://api.anthropic.com/v1/sessions/{SESSION_ID}/events`, with this JSON body:

```json
{"events": [{"type": "user.message", "content": [{"type": "text", "text": "Summarize the open issues"}]}]}
```

*Student:* Is it only for user messages?

*Instructor:* No. Creating a Managed Agents session is another request where you would inject the context the same way.